# Worktree isolation for Claude Code background sessions

A background session is a full Claude Code conversation that keeps running with no terminal attached. You create one by dispatching it from agent view (`claude agents`, in research preview) or by running `claude --bg`. Several can run at once on the same project, so their edits need to be kept apart.

Claude Code separates them with git worktrees, which are additional working directories of one repository. A new session begins in your working directory. Before it edits any file, Claude moves it into a worktree of its own under `.claude/worktrees/`. Parallel sessions can therefore read the same checkout while each one writes to a separate place. The move doesn't happen in certain skip cases, such as a session you backgrounded after opening it, or when isolation has been turned off.

The isolation is enforced both before and after the move. In a session that Claude isolates, the `Edit`, `Write`, and `NotebookEdit` tools reject main checkout paths under the current directory until the session has entered its worktree. From then on, Claude Code enforces the isolation for the session and for every subagent it spawns.

Subagents share their parent's location by default. Because a subagent inherits the session's working directory, its edits go into the session's worktree and leave your working copy alone. A subagent that needs a worktree to itself gets one through this line in its frontmatter:

```yaml
isolation: worktree
```

Passing `isolation: "worktree"` at spawn time has the same effect.

Outside a git repository, and with no `WorktreeCreate` hook configured, this protection is absent. Sessions write straight into the working directory with nothing separating them, so avoid running parallel sessions that edit the same files there.